Deployments of self-hosted Claude Managed Agents older than 0.13.0 can upgrade to 0.20.0 without installing the releases in between, but they have extra preparation. The changes that apply to later starting points, such as 0.14.0 or earlier and 0.15.0 or earlier, still apply to them. On top of those, follow the changelog that ships inside the 0.13.0 archive.